**Class bookings in C# and a setting that should be left out**

Gym members text a C# booking service to ask whether the evening spin class has space. The developer considers these questions too simple for reasoning, so he sets the request's `Thinking` field to send `thinking: {"type": "disabled"}`. His chosen Claude model has thinking always on, and the Claude API returns a 400 `invalid_request_error`:

```text
"thinking.type.disabled" is not supported for this model. Use "thinking.type.adaptive" and to minimize thinking, set "output_config.effort" to "low".
```

A model with thinking always on has no off position. The fix is to delete the field, which is named `Thinking` in the C# and Go SDKs and `thinking` in the others. With it omitted, the model uses adaptive thinking. Since he wants as little reasoning as possible for booking replies, he also follows the error's advice and sets `output_config.effort` to `low`.